The bundle that `claude --cloud` uploads is a package of your local repository that Claude Code sends to a cloud session. For a full clone, it includes the repository history across all branches, plus uncommitted changes to tracked files. Untracked files are not included, so run `git add` on any file the cloud session should see. On macOS, Linux, and WSL, uncommitted changes to some credential and key files are excluded as well.